**One skill across several Office products**

A consultant who builds reporting tools is writing type definitions for a client whose staff use a report-formatting skill with Office Agent. The client wants to see that skill's daily activity separately for each Office product, and the consultant finds two similarly named objects.

Both belong to the Claude API's organization Analytics API, and they differ in scope. `AnalyticsSkillOfficeMetrics` holds Office Agent activity metrics for a single skill on a given day, broken out by Office product. `AnalyticsSkillOfficeProductMetrics` holds Office Agent activity metrics for a single skill on a given day within one Office product.

He therefore models the side-by-side view of all products on `AnalyticsSkillOfficeMetrics`, and the figures for any single product on `AnalyticsSkillOfficeProductMetrics`. The word `Product` in the longer name marks the narrower object. Each one describes one skill and one day.